# Code review: a shell check for a plugin marketplace archive

This bash script calls the Validate Plugin Marketplace Archive endpoint of Anthropic's Plugins API, which reports whether a zipped plugin marketplace would synchronize into claude.ai. The API works for Claude Enterprise organizations only, not for Claude Platform (Claude Console) organizations or those with HIPAA readiness enabled.

```bash
status=$(curl -s -o report.json -w '%{http_code}' \
    https://api.anthropic.com/v1/organizations/plugin_marketplaces/validate_archive \
    -H 'Content-Type: multipart/form-data' \
    -H "Authorization: Bearer $ANTHROPIC_API_KEY" \
    -F 'archive=@marketplace.zip')
[ "$status" = "200" ] && echo "passed"
```

**Comment 1: a header is missing.** The bearer-token `Authorization` header is right, but the request has neither `anthropic-beta: ce-plugins-2026-09-01` nor `anthropic-version`. The beta header is optional, and leaving it out makes `anthropic-version` mandatory. Add `anthropic-version: 2026-10-21`.

**Comment 2: 200 is not a pass.** A 200 response can carry `"valid": false`, so this script would print "passed" for a broken marketplace. Test the `valid` field.

**Comment 3: failures lose their code.** The endpoint's specific error codes, such as `unsupported_charset` or `sandbox_egress_restricted`, are the value of `error.details.error_code` in the body. Print that value.

**Comment 4: state the credential.** `ANTHROPIC_API_KEY` must be an Admin API key with the `read:plugins` or `write:plugins` scope.

Revised version:

```bash
# Needs an Admin API key with read:plugins or write:plugins
status=$(curl -s -o report.json -w '%{http_code}' \
    https://api.anthropic.com/v1/organizations/plugin_marketplaces/validate_archive \
    -H 'Content-Type: multipart/form-data' \
    -H 'anthropic-version: 2026-10-21' \
    -H "Authorization: Bearer $ANTHROPIC_API_KEY" \
    -F 'archive=@marketplace.zip')

if [ "$status" != "200" ]; then
  echo "HTTP $status"
  jq '.error.details.error_code' report.json
  exit 1
fi
[ "$(jq '.valid' report.json)" = "true" ] || exit 1
echo "passed"
```